**Sorting finished runs by why they stopped**

Lena's team runs nightly data-cleanup agents, and the morning report only says "finished" or "failed". She wants to see whether a run completed, hit a limit, was stopped by a hook or met an API problem.

In the TypeScript Agent SDK, the optional `terminal_reason` field on `SDKResultMessage`, the final result message, says why the agent loop ended. Its value is one of `"completed"`, `"max_turns"`, `"tool_deferred"`, `"aborted_streaming"`, `"aborted_tools"`, `"hook_stopped"`, `"stop_hook_prevented"`, `"background_requested"`, `"blocking_limit"`, `"rapid_refill_breaker"`, `"prompt_too_long"`, `"image_error"`, `"model_error"`, `"api_error"`, `"malformed_tool_use_exhausted"`, `"budget_exhausted"`, `"structured_output_retry_exhausted"`, `"tool_deferred_unavailable"` or `"turn_setup_failed"`.

```typescript
// inside the loop over query() messages
if (message.type === "result") {
  console.log("Loop ended because:", message.terminal_reason);
}
```

Both the success and error forms of the result define the field, so Lena can record it for every run and group the report by it.